`allowedMcpServers`, the Claude Code allowlist of MCP servers users can add, tightens its matching according to the entry types it contains. Once the list has any `serverCommand` entry (a command with its arguments), a stdio server must match a `serverCommand` entry. Once it has any `serverUrl` entry (a URL pattern), a remote server must match a `serverUrl` entry.